Whether you have to move a session's credential yourself depends on where the tools run in a self-hosted Claude Managed Agents deployment. With an in-process worker, nothing is needed, as the worker reads the `secret` off the claimed work item. Launch a sandbox per session and delivery becomes your job. Hand the value to the sandbox serving that session alone, keeping it out of logs, shared volumes and images. The two delivery routes are the `ANTHROPIC_WORK_SECRET` environment variable and the explicit `work_secret=` (Python), `workSecret` (TypeScript) or `WorkSecret` (Go) option.